**Q: `claude plugin list` shows "is added but ignored" followed by "Its git URL can't be used." What failed?**

The source URL recorded for that marketplace is one Claude Code refuses to clone or fetch from. A marketplace is a catalog that Claude Code installs plugins from, and its entry lives in `~/.claude/plugins/known_marketplaces.json`. Claude Code checks the entry whenever it reads that file, and a failure stops the marketplace and its plugins from loading. Two wordings point to the URL:

```text
Its git URL can't be used: <reason>
Its URL can't be read as an https:// or http:// address
```

Run `claude plugin marketplace remove <name>` in your shell, then add the marketplace again from a supported source or a local path. Removal uninstalls the marketplace's plugins, so reinstall them afterward.